**Does a small tool set need on-demand loading on the Claude API?**

Not while its schemas total less than roughly 10K tokens, because searching for a definition is then just overhead. The picture changes when schemas grow past that size, which happens quickly in applications connected to MCP servers. At that point it pays to keep seldom-used definitions out of the request's context until they are needed. The Claude API mechanism is tool search, with `defer_loading` set on the tools that are rarely called. Cost per completed task on an eval shows whether the change helped.